A Terraform configuration can read many details of an Anthropic Workspace without setting them. Identity and labels come from `id`, `name`, `display_color` and `tags`; timestamps from `created_at` and `archived_at`; encryption details from `compartment_id` and `external_key_id`; data handling from `data_residency` and `inference_data_privacy`; and the attached user profile from `user_profile_id`. These eleven make up the full read-only list of the Anthropic Terraform provider's `anthropic_beta_workspace` data source.